For every tender, a construction estimating app needs a bill of quantities followed by a bid summary built from it. To save time, the developer queues both graded jobs in the same session back to back.

Claude Managed Agents (beta) allows one active outcome per session, an outcome being a goal that a grader checks against a rubric. Send the first `user.define_outcome`, then watch for a `span.outcome_evaluation_end` event with a terminal result: `satisfied`, `max_iterations_reached`, `failed` or `interrupted`. Only after that should the second `user.define_outcome` go out. A `needs_revision` result means the first job is still in progress.

Session state matters too. While the session waits on the client (`stop_reason: requires_action`) or is paused at its budget (`budget_reached`), it accepts only settle events, and a chained `user.define_outcome` returns a 400. The session retains history across chained outcomes, so the summary can build on the earlier work.